After an application runs several tools for Claude through the Messages API, each output has to identify which request it belongs to. Every `tool_use` block, Claude's request for a tool, has its own `id`, such as `toolu_02`. The output is returned in a `tool_result` block, and that `id` is copied into the block's `tool_use_id` field. The Python code below starts such a block for a tool call named `call`:

```python
result = {"type": "tool_result", "tool_use_id": call.id}
```